A smart-speaker company relays Claude API streams through its own lightweight proxy, which assembles each content block by hand. The proxy hangs on some replies while waiting for pieces of a reasoning entry that never come.

Two block types stream differently. A normal thinking block opens empty in `content_block_start`, streams `thinking_delta` events, sends one `signature_delta`, and closes with `content_block_stop`:

```sse
event: content_block_start
data: {"type":"content_block_start","index":0,"content_block":{"type":"thinking","thinking":"","signature":""}}

event: content_block_delta
data: {"type":"content_block_delta","index":0,"delta":{"type":"signature_delta","signature":"EqQBCgIYAhIM1gbcDa9GJwZA2b..."}}

event: content_block_stop
data: {"type":"content_block_stop","index":0}
```

The `thinking_delta` events come before the `signature_delta`. A `redacted_thinking` block, holding encrypted data for reasoning redacted for safety, instead arrives whole in `content_block_start`, so the proxy should store it immediately. An estimated token count can follow it. That count is in beta behind the `thinking-token-count-2026-05-13` header, and the proxy must allow for those events even though a redacted block has no text field.